`mail` and `console.url` are the parts of the settings file that configure email on a self-hosted Claude Managed Agents server. The `mail` section names the SMTP host, sender, recipients and sign-in name, while `console.url` supplies the address that the emails link to.

```yaml
mail:
  host: smtp.example.com
  from: cma-server@example.com
  recipients:
    - alerts@example.com
  username: mailer
console:
  url: https://cma.example.com
```

Each email is delivered to every address under `recipients`, and the recipients are visible to one another.